Imagine reading the stream of a Claude Managed Agents session with async tools (beta, header `managed-agents-2026-04-01`) and finding an error result on a call that your application hasn't answered. The call may have been denied, or it may be a built-in or MCP call that failed. The other explanation is that the server closed the call, for example at an interrupt. Your code should halt the call's work itself when that work must not go on.